"That code only runs if someone turns on the legacy option, so why is it on the list?" asks a developer of a VPN daemon, reading an inventory from the Claude Security plugin for Claude Code. The plugin's Early Reachability Audit computes reachability, meaning whether input can get to a code path, regardless of configuration.

Its reasoning is that the operator, not the attacker, chooses the configuration, and deployments in the field run all of them. Every configuration-gated branch is therefore treated as takeable. The legacy option is not ignored: the options a path requires are recorded as metadata on that path, so the developer can see the condition. They are never used to prune the path from the audit, which is why the optional code appears beside the code that runs by default.